**Why the coding engine uses just one of the proxies**

Devon's company routes different hosts to different proxies, and it runs Claude Desktop on 3P (third-party) against Amazon Bedrock. He notices that his Code sessions seem to use only one proxy.

The agent, which is the Claude Code engine behind sessions in the Claude and Code tabs, does not read the OS proxy settings itself. When a session starts, the app asks the OS which proxy applies to the inference endpoint: the gateway URL, or the provider endpoint for Google Cloud's Agent Platform, Amazon Bedrock or Microsoft Foundry. If the OS names a proxy, the app hands that one proxy to the agent:

```
HTTPS_PROXY=http://proxy.example.com:8080
HTTP_PROXY=http://proxy.example.com:8080
NO_PROXY=localhost,127.0.0.1,::1,.local
```

The agent uses that proxy for its own traffic. Only `http://` and `https://` proxies are handed over. To predict the result, Devon checks what the OS answers for the Bedrock endpoint.